Mei leads a team whose insurance-claims agent has gathered two years of special cases, hand-written rules and workarounds around Claude. A more capable model has arrived, and she must decide whether that accumulated structure should stay as it is.

Anthropic's April 2, 2026 article on agent harness design argues that it should be re-examined. An agent harness, the loop, tools, context management and guardrails around a model, encodes assumptions about what Claude can't do on its own. The article says those assumptions need to be re-tested with each step change in Claude's capability. Parts that compensate for a weakness that has disappeared become dead weight, and removing them matters because dead weight can bottleneck Claude's performance.

The method it gives is to prune an application's structure and boundaries over time by asking one question: "what can I stop doing?"